To save time, a DevOps engineer is about to allow a long list of domains for Claude Code sessions on her team's self-hosted runners. She reasons that sessions never receive the services' credentials, so extra domains cost nothing.

Behind the self-hosted Agent Proxy (public beta), a session can send anything it has read, such as the team's code or an API response, to any host it can reach. That includes every host allowed by a Claude Tag bundle, the named set of access that holds connectors and allowed domains. She should allow only the hosts, methods, and paths that sessions need.

Some Anthropic hosts are allowed by default, and she can block requests to them. To block by a request's content, she can install a request hook, which can block or answer a request before the proxy checks it with Anthropic. Request hooks have limits of their own.